**Why Claude Code may not ask for a login on first launch**

When credentials from an earlier sign-in are already present, Claude Code can go through first launch without showing its login prompt. One such case is a rebuilt dev container whose credentials are kept in a volume. An expired sign-in, an administrator's login restriction or a version older than v2.1.290 can bring the prompt back. The other case is a user who signed in from the shell ahead of the first session with this command:

```bash
claude auth login
```